Two teammates on a moving-company quote assistant disagree in code review. One wrote the call that trades an approval code for tokens with `key=value&key=value` pairs. The other wants it rewritten as JSON, like the rest of their service, and pushes a commit that changes the body but leaves the headers alone.

Either format is valid in Claude Platform OAuth (a beta whose behavior can change). The pushed authorization request (PAR), token and revocation endpoints on `auth.claude.com` each take a JSON body or a form-encoded one. The commit's real flaw is the header: `Content-Type` has to match the body that is sent. A form body is labeled `application/x-www-form-urlencoded`, so that label must be replaced when the body becomes JSON.

```text
JSON body          ->  Content-Type: application/json
Form-encoded body  ->  Content-Type: application/x-www-form-urlencoded
```